**Intermittent 400s, long conversations only. We fix typos in earlier user messages before resending the history to Claude. Related?**

It could be. On the Claude Messages API, once a request has been sent, three of its parts should stay as they were for the rest of the conversation: the `system` field (the system prompt), the `tools` and the messages. If any of them changes, sending `thinking` blocks back to a model with preserved thinking can return a 400 error. Correcting an earlier user message is a change to the messages.

Dropping the `thinking` blocks isn't the way out during tool use, where `thinking` and `tool_use` blocks must be returned as they came. Extend the history instead: add the response's `content` array unchanged as an `assistant` message, then add the next `user` message.